API settings, reached in claude.ai through **API** under **Organization settings**, is the page you visit twice when replacing an Enterprise Admin API key for a single Claude Enterprise organization. On the first visit, find the **Keys** section and click **Create key** to make the new key. Return after your program's calls succeed with it, and delete the old key on that same page.